**One person's Slack login, one vault (Managed Agents, Ruby SDK)**

Alice uses your product and has authorized Slack through OAuth, and an agent session will need that credential. One pattern in Claude Managed Agents (beta) builds the credential store around her: it carries her name for display and records her user ID, `"usr_abc123"`, as metadata. The Ruby call is `client.beta.vaults.create(display_name: "Alice", metadata: {external_user_id: "usr_abc123"})`. What comes back is a vault object with an ID in the form `"vlt_01ABC..."`. Her Slack credential then goes into that vault, using the ID as the first argument of `client.beta.vaults.credentials.create`.